**Anatomy of a streamed response in the Claude API**

When an application streams from the Claude API over raw HTTP, the reply arrives as a series of named events. The description below follows the evaluation answers in the Claude Cookbook guide "Retrieval augmented generation", published on July 2, 2024 and recorded on older Claude 3 models.

The events come in a fixed order:

```
message_start
  content_block_start      (this group repeats for each content block)
  content_block_delta
  content_block_stop
message_delta              (one or more)
message_stop
```

Ping events are the exception to the ordering. One can appear at any point in the stream, so its position tells the client nothing about how far the response has progressed.

The opening event, `message_start`, contains a Message object whose content is empty. It is a shell for the response, and the actual output arrives afterwards, block by block.

A content block is one unit of output, such as a passage of text or a request to use a tool. Every block has a start event, its delta events and a stop event. A delta is an incremental update to the block, and the July 2024 guide recorded two types:

- **Text deltas** carry strings of text.
- **Input JSON deltas** carry pieces of the JSON object that forms a tool's input, in a field named `partial_json`.

The two types call for different handling. A fragment in `partial_json` is only part of a JSON object, so the client accumulates the fragments and parses the complete JSON once `content_block_stop` has been received.

After the last block closes, the stream sends its `message_delta` events. The final event is `message_stop`, which marks the end of the response.